**Rollout note: Claude Code projects on Team and Enterprise plans**

Projects in Claude Code are in public beta. A project is a conversation in which Claude starts a thread for each task. On Team and Enterprise plans, two project capabilities depend on an Owner before members can use them.

**Threads on a member's own computer.** These run through Remote Control, which makes a thread a Claude Code session in a local folder. Remote Control has to be on for the organization, and turning it on is an Owner's job. Each member then connects a folder on a computer with Claude Code v2.1.302 or later. In the Claude desktop app that takes two actions: choosing **Continue and start new sessions** or **Only start new sessions** in the Remote Control dropdown, and adding the folder to the **Folders** list in the app's settings. Threads can use the computer while the app stays open. A member who doesn't see the dropdown should connect from a terminal instead.

**Messages between projects.** This lets Claude in one of a member's projects contact Claude in another of that member's projects, to hand over work, relay a decision, or ask something. Pro, Max, and Ultra plans have it available already. On Team and Enterprise, an Owner first turns on the **Messages between projects** setting at **Organization settings > Projects** (claude.ai/admin-settings/projects).

With that setting on, the member still decides. The first time they message a given project, Claude displays the message and waits for a choice: **Deny** doesn't send it, **Allow once** sends that one message, and **Always allow** sends it and permits the two projects to message each other afterward.

| Capability | Owner action on Team and Enterprise |
| :- | :- |
| Local threads | Turn on Remote Control for the organization |
| Cross-project messages | Turn on **Messages between projects** |